In its front matter, the `zoom-video-sdk-ios` skill from the partner-built Zoom plugin (in Anthropic's `knowledge-work-plugins` repository) is set to `user-invocable: false` and lists five trigger phrases related to the Zoom Video SDK on iOS. The relevant lines are:

```yaml
user-invocable: false
triggers:
  - "video sdk ios"
  - "zoom video ios"
  - "ios custom video"
  - "xcframework video sdk"
  - "ios video session"
```